Memory is the condition that decides whether a new Claude chat starts empty. Unless memory is on, a new chat begins with nothing from the user's earlier chats. The Claude Academy course AI Fluency for Scientists (beta) states this while explaining context, which is everything Claude reads before replying: the message, the rest of the chat and any attached files.